**Worked example: five statements from a new prospect**

Suppose an advisor using Anthropic's Claude for Financial Advisors plugin uploads five files for a prospect and runs the prospect-intake skill. Its instructions to Claude play out as follows.

*Dispatch.* Claude sends five `Agent(claude-for-financial-advisors:statement-extract)` calls in a single message, one per file, each with `run_in_background: false`. The files are read concurrently and each record is due back within the turn.

*A refusal.* Four records return, but the fifth dispatch is refused because the concurrent-subagent limit is reached. Claude reads the fifth file inline, using the same extraction schema the subagents follow. An error, or a record still missing when Claude would otherwise end its turn, is handled the same way, because the skill forbids ending a turn with a file outstanding.

*Consolidation.* An IRA in the first file appears again in the fourth. No subagent could have noticed, since each saw one file only, so spotting the overlap falls to the main session. Claude normalizes all five files into one consolidated view and flags the apparent duplicate. It also flags a partial scan in the second file, a missing cost basis in the third, and a stale statement date in the fifth, rather than working around them silently.

*Naming.* The working folder already holds `prospect-summary.md` from another prospect. That file must not be replaced, so Claude takes the first number free for all three outputs and writes `prospect-summary-2.md`, `analyst-handoff-2.md` and `what-to-expect-2.md`. Had `what-to-expect-2.md` also existed, all three would take `-3`. Later files follow the chosen names, for example `prospect-summary-2-compliance-redraft.md`.